Picture a Go service whose connection to the Claude API can't be established. A check for `*anthropic.Error` comes back false, because no API response exists for the Anthropic Go SDK to report, and errors from outside the API carry other types. For the can't-connect case, the second branch of the handler should target `*url.Error`, inside which there might be a `*net.OpError`.

```go
var apierr *anthropic.Error
var urlErr *url.Error
switch {
case errors.As(err, &apierr):
	println("API returned an error status")
case errors.As(err, &urlErr):
	println("could not connect")
}
```